**We run NetSuite off exports only. Will the Claude for Manufacturing skills keep nagging us to hook up a connector, and how will we know where the numbers came from?**

They are told not to nag. When the `### Systems` section of your plant profile lists a system as `file`, the plugin's shared reply rules have a skill working from that system's exports say so, in a line such as *"NetSuite: from the export, per your profile"*. The skill does not tell you the system "needs authorising", and it does not hand you connector setup steps. The one exception is when you ask how to connect the system yourself; then the setup steps can be given.